**Q: Vm Disk Cleanup plugin: just one skill inside, right? What's it called?**

Right, there is one. On the Claude marketplace, the "What's included" part of the Vm Disk Cleanup listing shows a single item, a skill named `vm-cleanup`. The two names differ slightly, which is easy to miss: the plugin is Vm Disk Cleanup, with `vm-disk-cleanup` in its marketplace address, while the skill drops the word "disk" and is simply `vm-cleanup`. As for what the plugin is for, its listing says that it prevents and recovers from disk-full errors in Cowork session VMs and Claude Code environments, clearing caches, temp files, build artifacts and node_modules in a phased cleanup.